A freelance project coordinator named Tomás has been asked by a client whether an AI assistant could help with the client's planning data. Before answering, he needs to know which kinds of records the assistant could reach. Would it cover only individual tasks, or also the people on the team and the larger projects?

The client tracks work in Zoho Sprints, so the relevant option is the Zoho Sprints MCP connector in the Claude marketplace, which lets AI assistants manage agile work through natural language. According to its listing, the connector can work with projects, sprints, work items, users and related project data.

Tomás can therefore tell the client that the stated scope includes users and whole projects as well as sprints and work items, and he can attribute that scope to the marketplace listing.